`--session-id` identifies the Claude Managed Agents session that an `ant` CLI events command acts on. Three commands take it: `ant beta:sessions:events send`, `ant beta:sessions:events list` and `ant beta:sessions:events stream`. Its value is the `id` field in the JSON that `ant beta:sessions create` returns, such as `session_01JZCh78XvmxJjiXVy3oSi7K`. Used with the stream command:

```bash
ant beta:sessions:events stream \
  --session-id session_01JZCh78XvmxJjiXVy3oSi7K \
  --format jsonl
```